Before promising a grant-tracking feature to a nonprofit client, a Python contractor wants a smoke test: can Claude open a page and report what it says? She has signed up with a provider that publishes a driver, the class that operates the browser.

The browser toolset, in beta in Anthropic's Python SDK, handles this with the tool runner. The package and class below are made up, so she replaces `example_browser_provider` and `ExampleBrowser` with her provider's names and sets them up as that provider's docs describe.

```python
from anthropic import Anthropic
from example_browser_provider import ExampleBrowser  # made-up provider

client = Anthropic()
with ExampleBrowser() as browser:
    runner = client.beta.messages.tool_runner(
        model="claude-opus-5-6",
        max_tokens=1024,
        tools=[browser],
        messages=[
            {"role": "user", "content": "Open example.com and tell me its heading."}
        ],
    )
    for message in runner:
        print(message)
```

The loop stays inside the `with` block, and this client calls the Claude API.